Before letting Claude Code run deployment scripts, an infrastructure consultant wants to know which logins those commands can't read. Claude Code's Bash sandbox, which restricts Claude's shell commands, hides these locations from sandboxed commands by default on macOS, Linux, and WSL2 (v2.1.341 or later):

- SSH: `~/.ssh`
- AWS: `~/.aws`
- Google Cloud: `~/.config/gcloud`
- Azure: `~/.azure`
- Okta: `~/.okta`
- Vault: `~/.vault-token`
- Terraform: `~/.terraform.d/credentials.tfrc.json` and `~/.terraformrc`
- GnuPG: `~/.gnupg`
- Claude Code: its sign-in token files

Inside `~/.ssh`, the files `known_hosts`, `allowed_signers`, and up to 100 `*.pub` files stay readable. The list applies only to sandboxed commands, and some Claude Desktop sessions leave these locations readable, so she checks which kind of session she is using.